Delegation from a coordinator agent to a subagent in Claude Managed Agents multiagent sessions (beta) is non-blocking. The coordinator uses its automatically provided delegation tools to spawn an agent from its roster, and that spawn returns right away without the result. The subagent works in its own thread, a context-isolated event stream running in the shared container. Its report reaches the coordinator in a later turn, and the report is the only part of the subagent's work that enters the coordinator's context.